An audio tour app converts replies to speech, and visitors occasionally hear markup read aloud. The app uses Claude Opus 5 with thinking disabled. Its system prompt contains "Never reason before answering" and, as an attempted patch, "Never output `<thinking>` tags."

Claude Opus 5 can emit `<thinking>` tags or other internal XML tags into its visible response when thinking is disabled, and both prompt lines need attention. A rule telling the model not to think or not to reason increases tag leakage, so it should be removed. An instruction that names thinking tags is less effective than a general one, so the patch should be replaced with:

```text
Do not include internal or system XML tags in your response.
```

If the app can allow it, the primary mitigation is to keep thinking enabled and control token cost with lower effort.